**Decision guide: is the document ready for /signature-request?**

These questions follow the logic of the signature-request skill in Anthropic's Legal Productivity Plugin.

**Does the situation fit the skill?** It is intended for a contract that is finalized and ready to sign, for verifying entity names, exhibits and signature blocks before sending, and for setting up an envelope (a signature request) with sequential or parallel signers.

**Is the text settled and complete?** The pre-signature checklist requires the final, agreed form with no open redlines, and every exhibit and schedule attached. Dates must be correct or left blank for the execution date.

**Are the signature blocks right?** Two checklist items apply. The blocks must show the correct legal entity names, and they must match the authorized signers. The skill's tips single out incorrect legal entity names as the most common signing error and advise checking them carefully.

**Has it been cleared?** The last two of the seven items ask whether any required internal approvals have been obtained and whether appropriate counsel has reviewed the document.

**What if no e-signature tool is connected?** The skill still applies. It tells Claude to generate a signing instruction document, provide the contract formatted for wet signature (signing by hand) or manual e-sign, and list every signer with contact information.

**Where does the request stand?** The skill's output report gives one of three statuses: "Sent for signature", "Ready to send" or "Issues to resolve first". Beneath the status, a next-steps list covers what happens after sending, how long turnaround is expected to take, and the follow-up if signatures have not arrived within a set number of days.